**Q: I typed "create a LaTeX document" and figured that was all Claude needed. Does the phrasing really matter for how my course notes end up looking?**

It does. To avoid default output, frame the design goal specifically when asking Claude for course materials. "Create a LaTeX document" names a file format and says nothing about visual quality. Replace it with wording that sets a standard, such as:

```
design this like a premium calculus textbook from a major publisher
```

or a comparison to a known book:

```
match the visual sophistication of Stewart's Calculus
```

Either phrase tells Claude what level of design to aim for. You can pair this framing with explicit visual requests, such as colored theorem boxes made with the `tcolorbox` LaTeX package.